Claude for Outlook inputs and outputs are deleted on Anthropic's backend within 30 days of receipt or generation. Exceptions to that period are described in Anthropic's privacy article "How long do you store my organization's data?". The Outlook add-in does not inherit custom data retention settings, so a custom setting that an organization has configured does not carry over to Claude for Outlook use.